**No "Plugins" item in my Claude Desktop sidebar at all. Claude for Government account. Did my admin disable plugins?**

The more likely explanation is your app version. In Claude Desktop releases earlier than 18.57950.0, the sidebar entry is named **Customize**, not **Plugins**. Open **Customize** and go to its **Plugins** tab; your plugins are listed there.

Since those releases are also older than 19.9903.0, you select **Discover** to view the plugins your administrators have provided. Before 18.35363.0 you also select the **Organization** tab in **Discover**, and before 2.2553.0 **Discover** is called **Browse**. From 18.57950.0 on, the sidebar item reads **Plugins** directly.